**404 from Get Review Item**

A 404 response from `GET /v1/compliance/review/items/{item_id}`, the Claude API's beta Compliance API endpoint for flagged messages, has three meanings: the message doesn't exist, it isn't flagged, or your credential can't read it. Even a message that really is flagged may produce a 404 when it lies outside your credential's organization, or when it belongs to your end customer's user profile or Workspace.